**Boot failure from an unquoted guardrail version**

When a Claude apps gateway fails at boot after an Amazon Bedrock guardrail is added to `gateway.yaml`, look for an unquoted number. A published guardrail version written as a plain `1` is rejected, while `"1"` works, and `DRAFT` is the other accepted form. That value belongs in `version`, next to `id`, which names the guardrail by ID or by full ARN. Both keys sit in the `guardrail` block of a `provider: bedrock` upstream, supported from Claude Code v2.1.281 on the gateway server.

```yaml
upstreams:
  - provider: bedrock
    region: us-east-1
    auth: {}
    guardrail:
      id: gr-abc123
      version: "1"    # keep the quotes
```